A network engineer named Sunita has a proxy host that Amazon Bedrock traffic is supposed to pass through. She needs Claude Desktop on 3P, the third-party inference deployment, to send its requests to that address.

The key for this is `inferenceBedrockBaseUrl`, a string available since version 1.2581.0 and labelled **Bedrock base URL** in the in-app configuration window. It points the app at a VPC endpoint or a gateway proxy. The value is `https://` and the host, followed by any path the host needs:

```xml
<key>inferenceBedrockBaseUrl</key>
<string>https://bedrock-proxy.example.corp</string>
```

Amazon's Bedrock Mantle hosts need the path `/anthropic`, so a Mantle URL includes it after the host. Sunita sets the key in an MDM profile, where it needs no user approval and has no origin limit. A value delivered by a bootstrap server is subject to consent and origin rules.